Each run of a furniture retailer's product-tagging job takes about fifteen minutes, and its developer would like the Claude API credential to last no longer than that.

With Workload Identity Federation (WIF), the job exchanges its identity provider's JWT for an Anthropic token under a federation rule, and the rule's `token_lifetime_seconds` limits how long that token lives. The default is 3,600 seconds, while the Console's **Connect workload** wizard prefills 600. Setting it to 900 gives a fifteen-minute ceiling.

The value is an upper bound and not a promise. The minted lifetime is the lesser of `token_lifetime_seconds` and twice the time remaining on the presented JWT, so a JWT near expiry yields a shorter token. Whatever the inputs, the lifetime never drops below 60 seconds. If a token runs short mid-job, the Anthropic SDK reruns the exchange before it expires.